The Tournament Bracket Maker plugin for Claude produces brackets in one of two formats. The first is a knockout, also called an elimination draw. The second puts a group stage, with its tables, ahead of the knockout. Its marketplace listing on claude.com phrases the choice as "a knockout, or a group stage with tables before it."